**Optional fields or nullable fields in a report schema?**

*I normally leave optional keys out of `required`. The Claude Cookbook vulnerability detection agent marks everything required instead. What's the reasoning?*

That Python Claude Agent SDK tutorial (April 22, 2026, using `claude-opus-4-7`) lists every key in `required` so the model never silently drops a field. "Not applicable" is expressed as a `null` value instead of a missing key, which means the model doesn't have to guess about optionality. Nullable fields use a two-type union:

```python
"recommendation": {"type": ["string", "null"]},
```

A finding with no recommendation yet still carries the key, as `"recommendation": null`. Five of the six finding fields are nullable this way: `id`, `category`, `file`, `description` and `recommendation`. The exception is `severity`, a plain string enum that cannot be null.